A data scientist wants one agent to hand number extraction and risk reading to helpers, and she expects to learn a special kind of object for it. Anthropic's Research Desk workshop (anthropics/cwc-workshops) teaches that Claude Managed Agents needs none: sub-agents are agents, and the coordinator just lists them. TODO(workshop-3), a stub in `src/lib/provision.ts`, applies this to the filing analyst, the agent that coordinates two specialists, a financials extractor and a risk analyst. She gives the analyst a multiagent coordinator roster made of those two specialists plus this entry:

```ts
{ type: "self" }
```

She also attaches a skill, the edgartools manual for pulling SEC data in `skills/edgartools/SKILL.md`, which the analyst agents load on demand. The stub belongs to Act 2, "Staff the desk".